**Q: I want to add a small utility function to the Anthropic Python SDK. As long as I leave it out of the docs, it counts as internal, doesn't it?**

No, documentation doesn't decide it. According to the CLAUDE.md in the anthropic-sdk-python repository, anything importable without an underscore is public, documented or not. For that reason new modules, attributes and parameters start private and are made public on purpose.

The bar for going public is that users need the name, because every public name has to be supported from then on. A helper, constant or parameter that only the SDK uses stays private, even if exposing it would be convenient. If your function is for the SDK's own use, keep it private with an underscore.